Zoom Apps SDK initialization follows four rules in the zoom-apps-sdk skill of the partner-built Zoom plugin, found in Anthropic's knowledge-work-plugins repository. First, `config()` must be called before any other SDK method. Second, only the capabilities (SDK APIs) listed in `config()` are available. Third, those capabilities must match the app's OAuth scopes in Zoom Marketplace. Fourth, the app should check `unsupportedApis`, returned by `config()`, so that it can degrade gracefully.